**The `max_tokens` automatic retry**

The automatic retry for `max_tokens` in Claude Code takes place when the `max_tokens` value exceeds the limit of a model or of a gateway. Claude Code 2.1.329 removed this retry. The next release, 2.1.330, reverted that removal, so the automatic retry is present again in 2.1.330 after being taken out one version earlier.